**Spring Security OAuth 2.0 login and Sign in with Claude's ES256 tokens**

*My Spring Security login expects RS256, but the ID tokens from Sign in with Claude have ES256 in the header. I figured I'd have to change the algorithm on Anthropic's end. Is there a Spring-side fix?*

There is, and it's the approach to try first. In Spring Security's OAuth 2.0 login, configure a resolver that returns ES256 as the expected algorithm. Spring's Advanced Configuration page for OAuth 2.0 login is the reference: https://docs.spring.io/spring-security/reference/servlet/oauth2/login/advanced.html.

Anthropic signs ID tokens for Sign in with Claude, a Beta Service, with ES256 by default. Switching the app to RS256 in the Claude Console is meant for libraries or services that can't verify ES256.